Mei is writing a document picker for an engineering team's Claude assistant. Before anyone can choose a file, she has to find out which documents the team's server holds, and she wants to know what actually passes between her code and that server.

With resources in the Model Context Protocol (MCP), the exchange is one request and one result. The MCP client sends a ReadResourceRequest carrying a URI, the identifier of the resource it wants. The MCP server answers with a ReadResourceResult. On a server that exposes `docs://documents`, a request for that URI returns a list of document names, which is what Mei's picker needs. In her Python client, the request is made like this:

```python
result = await self.session().read_resource(AnyUrl(uri))
```

She passes `docs://documents` as `uri`, and `result` holds the server's reply.